Competitor lists, teardowns, research summaries, video breakdowns and policy verdicts all come from one author: an AI model that Hermoso AI runs. That is how the Claude marketplace listing describes the output of the Hermoso Ad Research plugin, a read-only tool for researching the ads and posts already working in any market. Use of the plugin requires a Hermoso account.